**Optional client handling and recommended server practice for MCP logs**

Storing log messages, showing severity visually, offering search or filters, and displaying messages in the UI are all optional for a Model Context Protocol (MCP) client; each is a MAY. The sending side faces stronger expectations at SHOULD level: a server strips sensitive information, keeps its logger names consistent, puts relevant context into the `data` field of each message, and limits the rate at which it logs. These are the implementation considerations for Logging, which MCP version `2026-07-28` deprecates.